A generic retry wrapper sits around every outbound call in the onboarding service of a veterinary-clinic booking product. When a new clinic chain signs up, the service creates a Claude workspace through the Admin API, in an organization that uses customer-owned storage with Enterprise Frontier Safeguards (EFS, in beta). One create call came back with `workspace_created_incomplete`, and the wrapper was ready to fire it again three seconds later.

That response needs to be excluded from the retry logic. It means the workspace already exists even though the request didn't finish cleanly, and sending the same create request again makes a second workspace. The service should stop and follow the response's message, which usually says to update the workspace named in `error.details.workspace_id`. Organizations with Legacy Zero Data Retention (ZDR) handle that message differently: they archive that workspace and create a new one.